**Could one generic base class cover both vaults and credentials in my Claude Managed Agents client library?**

Nearly. In the Managed Agents API (beta), vaults store credentials that Anthropic manages on your behalf, and credentials are the individual secrets inside them. The two resources have six operations in common: create, list, get, update, delete and archive. A shared class can implement those, given a different base path for each: `/v1/vaults` for vaults and `/v1/vaults/{vault_id}/credentials` for credentials.

The credential subclass needs a seventh method. McpOauthValidate validates an MCP OAuth credential and has no counterpart among the vault operations:

```
POST /v1/vaults/{vault_id}/credentials/{credential_id}/mcp_oauth_validate
```

That brings the count to six endpoints for vaults and seven for credentials.